**How to get started with Idiolect, step by step**

Idiolect is a Claude marketplace plugin for getting text in your own writing voice. These steps follow the order in which its listing describes the product.

1. **Add the plugin.** The Idiolect page in the marketplace has an "Add to Claude" link, which opens in a new tab.
2. **Gather a few pieces of your own writing.** The samples should be things that you actually wrote, because they are the material from which your voice is captured. The listing states that your writing samples stay private.
3. **Capture your voice.** You do this one time. Idiolect uses the samples to build a portable profile of the way you write. Capturing is free.
4. **Get your voice card and score some text.** Both are also free features.
5. **Move on to drafts and rewrites.** Once the capture is complete, the listing says, each draft or rewrite returned by the connector sounds like you. Full ghostwriting requires the Pro tier.

The sequence matters at step 3. The promise about drafts and rewrites applies after the voice has been captured, so the profile comes first and the writing comes second.